An operations lead for a podcast-transcript search tool needs to tie the company's cloud account to its Anthropic organization. He assumed that typing the account into a form would finish the job, and he scheduled nothing on the cloud side.

On Claude Platform, this task is called linking a cloud account, and it's done in the Verification Portal for an AWS account, a Google Cloud project, or an Azure subscription. It has three parts. First, identify the account. Second, grant verification access, using the setup that the portal shows. Third, verify.

Entering the account covers only the first part, so he should plan for the access grant in his cloud as well. Until verification succeeds, the attempt is saved only in his browser, and other admins see the account as not linked.